# Worked example: reading a validation report for an uploaded archive

An administrator at a Claude Enterprise organization (one without HIPAA readiness enabled, which would rule out the Claude Plugins API) uploads a zipped plugin marketplace to the Validate Plugin Marketplace Archive endpoint. The plugin names below are illustrative, and the text fields are shortened.

```json
{
  "type": "plugin_marketplace_validation_report",
  "valid": false,
  "total_plugin_count": 3,
  "commit_sha": "9fceb02d0ae598e95dc970b74767f19372d61af8",
  "ref": null,
  "manifest_error": null,
  "manifest_error_code": null,
  "plugin_errors": [
    {
      "name": "release-notes",
      "error": "...",
      "error_code": "marketplace_sync_plugin_missing_manifest"
    }
  ],
  "plugin_warnings": [
    {
      "name": "style-check",
      "warnings": [
        {
          "error_code": "marketplace_sync_zipball_symlink_dangling",
          "message": "..."
        }
      ]
    }
  ]
}
```

`total_plugin_count` shows that `marketplace.json` declares three plugins. Had the file been unreadable, the count would be 0.

The entry in `plugin_errors` explains `valid: false`. A synchronization into claude.ai would skip `release-notes` entirely. Its `name` matches the plugin's entry in `marketplace.json`, `error` gives the reason, and `error_code` is the stable value for scripts to branch on.

The `style-check` entry plays no part in that verdict. `plugin_warnings` lists each plugin that has warnings, and every warning pairs a stable `error_code` (more may be added) with a `message` covering what the warning is about and what to do, if anything. Once no plugin would be skipped and `marketplace.json` remains well-formed, `valid` is true even with this warning present.

Because the input was an archive, `ref` is null. The `commit_sha` was taken from the archive's comment, where a Git host's download records it. It is not verified, and it would be null without such a comment. A repository validation instead reports the commit that was read.